**How many skills a session supports**

A session in Claude Managed Agents (beta) supports at most 500 skills. Skills are reusable, filesystem-based resources that give an agent domain-specific expertise. The unit of the limit is the session. Skills are counted once across all of the session's agents, so an individual agent does not receive a separate allowance of 500.